**Q: I run `claude agents` over SSH inside tmux, and the PR badge on each row is now a link. It used to be plain text. Can I get the plain version back?**

Yes. Set `FORCE_HYPERLINK=0` and the pull request badge renders as plain text.

The change came in Claude Code v2.1.217. Agent view, the research-preview screen for background sessions that `claude agents` opens, started rendering the pull request badge on a session's row as a hyperlink even when Claude Code couldn't detect terminal hyperlink support. SSH and tmux are examples of setups where that detection can fail. In versions before v2.1.217, the badge fell back to plain text whenever support wasn't detected, which matches what you remember.